**Confident but incorrect information from Claude**

Confident-sounding errors are a known challenge with Claude, which occasionally generates information that is plausible but incorrect. The risk is greatest with specific facts and niche topics. For high-stakes work, check the key facts independently of Claude. You can also ask Claude to cite its sources or to indicate its confidence level, and you can enable web search so that responses are grounded in current information.